**Two gaps in my port to Amazon Bedrock: scheduled deployments and session budgets. What do people use for these with Claude Managed Agents on AWS?**

Both features are missing from Claude Managed Agents on Amazon Bedrock (beta), and each has a stated replacement.

For recurring runs, use Amazon EventBridge Scheduler, the AWS service that can start sessions on a schedule. It takes the place of scheduled deployments.

For spending, the work moves into your own code. You can't set a session budget, so have your application track the `usage` field of each session. The C# and Go SDKs call that field `Usage`.